"We never asked for workflows, so they're off, right?" asks an engineer at a legal-translation vendor, after switching an existing agent over to the `multiagent_20261001` type and leaving the setting blank.

They are on. In Claude Managed Agents (beta), dynamic workflows let an agent start a workflow run, which suits work with many pieces, such as hundreds of documents. On the `multiagent_20261001` type, `workflows` is enabled by default in these cases:

- the agent is created with this type and `workflows` is missing or `null`;
- the agent is switched to this type and `workflows` is missing or `null`;
- an update sends `workflows: null`.

The engineer's switch matches the second case. The recommended practice is to write `workflows` out explicitly anyway. If the vendor decides it does not want runs, the explicit value is `workflows: {"type": "disabled"}`.